**My Claude agent's requests keep getting bigger. What can I cut without making the answers worse?**

Probably a good deal. Most agent requests to the Claude API include tokens that have no effect on the answer, and removing them seldom lowers output quality. There are two groups of levers.

Input trimming shrinks what enters the request. It covers dynamic filtering in the web fetch tool, image resizing for vision inputs, tool search with deferred loading of tool definitions, and programmatic tool calling.

Context lifecycle management controls what stays in a long conversation. Context editing removes stale tool results, and automatic compaction keeps a long loop from hauling its full history forward.

Measure each one on your workload, because some of these levers didn't save money in Anthropic's tests.